**Runbook: nightly cited extraction from meeting minutes with the Claude API**

*Purpose.* Each night a job pulls three fields from the day's minutes, along with citations (pointers to the supporting passages). It uses `claude-opus-5-6`, with citations enabled on each document.

*Features in use.* Citations are compatible with batch processing, token counting and prompt caching, so the job may use any of them. It doesn't use structured outputs, because those can't be combined with citations. The structure comes from the prompt and the job's own code.

*Prompt.* The text block after the document names the fields and fixes the layout:

```text
Extract these fields from the document: meeting_date, chair, decision.
Answer with one line per field in the form "field: value", and cite the document for each line. After the colon, write only the value, with no explanation or quotation.
```

*Building records from a reply.*

1. Go through the `text` blocks in order, appending their text to the current line and beginning a new line at every newline character.
2. Copy each block's `citations` onto every line that includes some of its text. A cited block might be just `Dana Ruiz`, or the full line `chair: Dana Ruiz`.
3. Discard lines without a colon.
4. Split the others at the first colon only, so that `decision: start at 9:30` keeps its time, and trim spaces from the name and the value.
5. Discard lines whose name isn't `meeting_date`, `chair` or `decision`. A closing remark such as `Note: minutes were brief` is removed here.

*Before writing a record.* Confirm that all three fields have a value and one or more citations. The API doesn't guarantee either, so failures go to the morning review queue.